The Customer Support plugin in Anthropic's knowledge-work-plugins repository includes five skills, which it bundles alongside its slash commands and connectors. They are named `ticket-triage`, `customer-research`, `response-drafting`, `escalation` and `knowledge-management`. Each one covers the methods for a part of support work; `ticket-triage`, for example, holds a category taxonomy and routing rules, and `response-drafting` holds tone guidelines and templates.